`instagram-carousel-performance` is a skill included in the Instagram Insights – Automations.app plugin, which is listed in the Claude marketplace and analyzes professional Instagram accounts. The skill concentrates on one post format, the carousel. As the plugin's listing describes it, the skill evaluates four aspects of Instagram carousels: their reach, saves, shares and creative structure.